Returning a terminal's environment to normal after administering a Claude Console organization with an `org:admin` token can be done in either of two ways. You can close the shell, or you can keep it open, unset `ANTHROPIC_AUTH_TOKEN`, and restore `ANTHROPIC_API_KEY` if you rely on it. Environment variables in other shells need no such repair, because the changes came from the `unset` and `export` commands that accompany the `ant` CLI sign-in, and those reach only the shell that ran them.